**Can I override `CLAUDE_CODE_REMOTE` or the messaging socket through `env` if I use managed settings? Those win over everything, right?**

Not for these variables. Claude Code ignores them in the `env` block of every settings file: user, project, local and managed alike. They fall into two groups.

Identity variables such as `CLAUDE_CODE_REMOTE` and `CLAUDE_CODE_ACCOUNT_UUID` belong to the hosting environments that Claude Code runs in, so no settings file can supply them.

`CLAUDE_CODE_MESSAGING_SOCKET` and `CLAUDE_CODE_MESSAGING_TOKEN` are variables that Claude Code exports itself. Ignoring them arrived in two steps: Claude Code v2.1.224 or later ignores the socket variable, and v2.1.228 or later ignores the token variable as well.